Claude Tag Bundle credentials added through the Claude Tag API (beta, Claude Enterprise only) suit services that take an API key, password or private key. Three cases call for something else. A service that uses another method, such as an OAuth sign-in or client secret, needs a connector added to the Bundle in claude.ai. A service that requires no credential only needs its host allowed. GitHub is handled by adding repositories to the Bundle.